**A middle ground between approving everything and skipping checks**

Approving most edits and commands by hand in Claude Code's Manual mode is slow, while `bypassPermissions` drops most safety checks and only suits an isolated container or VM. The option in between lets Claude proceed through routine steps uninterrupted and has a classifier model examine actions, following a fixed order, ahead of execution. Shell commands wrapped by the sandbox stay confined by it. Claude Code calls this permission mode auto mode, and since the classifier makes judgment calls, it can be wrong.